Choosing between a claude.ai chat and Claude Code matters for anyone who wants the Baton plugin to keep tasks and decisions between sessions. In a chat on claude.ai, Baton's hooks (its steps triggered by events such as a submitted prompt) are not loaded. Claude Code is the environment where Baton runs, whether it is opened from a terminal, inside an IDE or through the desktop app's Code tab.